`ant profile activate <name>` switches the default profile of the Anthropic CLI, where a profile is a saved Claude API login stored under a name. Its companion, `ant profile list`, prints the profiles for inspection. Since an interactive-login token covers at most one workspace, activating another profile is how the default moves between workspaces.

```sh
ant profile list
ant profile activate <name>
```